**Q: I grouped skill usage by RBAC group, added up the rows, and got more than the organization total. Is this a bug in the Claude API?**

That result is expected. With `group_by[]=rbac_group_id`, the endpoint `GET /v1/organizations/analytics/skills` (Claude Enterprise plan, `read:analytics` scope) attributes a user to every group they held at any point during each covered UTC day. A member of two groups shows up under both, and so does someone who switched groups during the day. The grouped rows therefore aren't an exclusive partition and can sum above organization-level totals.

```http
GET /v1/organizations/analytics/skills?date=2026-03-10&group_by[]=rbac_group_id
```

Read each row as that group's own usage. When you need the organization's figure, request it without `group_by[]` rather than summing the groups.